**Q: I've shipped a few agents with regular tool use on the Claude API. When is it worth switching to programmatic tool calling?**

Two situations call for programmatic tool calling (PTC), in which Claude writes a script that invokes tools as functions in the code execution container.

The first is a task with many sequential tool calls. Standard tool use spends one round trip per call, each adding latency and tokens, whereas PTC composes the calls into a script.

The second is large intermediate results that you want filtered before they reach the context window. With standard tool use, each result lands in Claude's context. With PTC, the script receives the results and trims them, and Claude gets only the final output.